A `failed` result is the right answer, in an async tool loop on the Claude Messages API, when a quick tool fails or a slow tool can't start. In Python, the shape is as follows, with example text:

```python
{
    "type": "tool_result",
    "tool_use_id": call.id,
    "content": "api: the test run could not start.",
    "status": "failed",
}
```

The error shouldn't end the loop. If it did, Anthropic's tutorial program would lose Claude's response along with any late results (results of background calls) that it was about to send. Their calls would stay `running`, and sending the conversation again can then return the `unexpected tool_use_id` error.